To keep a candidate from hearing the same question twice in a two-person panel, questions can be assigned ahead of time and the panelists given separate competencies. One takes product judgment and explores how the candidate makes tradeoffs, while the other takes cross-functional collaboration with engineering and design. Anthropic's Small Business plugin shows this arrangement for a made-up Senior Product Manager hire in the worked example of its job-post-builder skill.